**I'm new to the Slack plugin from the knowledge-work-plugins repo. What does the output of its channel-digest command look like?**

The channel-digest command of the partner-built Slack plugin in anthropics/knowledge-work-plugins gives Claude a fixed template. The digest opens with a heading that carries today's date. Each channel then gets its own heading, written with a `#` and wrapped in asterisks, and that channel's summary points appear as bullets beneath it:

```
*Channel Digest — <today's date>*

*#channel-1*
- Summary point 1
- Summary point 2

*#channel-2*
- Summary point 1
- Summary point 2

...
```

The `<today's date>` placeholder is filled with the current date, and the pattern repeats for each further channel. Each channel's list is kept to 3-5 bullet points at most.